Years ago, an inventory-planning service pointed some client requests at the Default Workspace and forgot about them. Its developer assumes that a new retention agreement with Anthropic will affect only the workspace he picks.

The reach is wider. For a company with Legacy ZDR (zero data retention), accepting the Platform Zero Data Retention terms in the Verification Portal gives its workspaces access with ZDR to the models that the terms cover. Once access is on, it covers every workspace without 30-day retention in the organization that serves the end customers (the service's clients). The Default Workspace is included.

That matters because end customers who aren't eligible must use standard data retention on the covered models. The developer needs to set up their separate workspace, with 30-day retention, before sending their requests to these models.